**Session messaging and `context.notify`**

`ActionContext` in Anthropic's Email Agent Demo gives an action three methods for injecting messages into the chat session: `addUserMessage`, `addAssistantMessage` and `addSystemMessage`. It also provides `context.notify` for showing notifications. The `priority` option of a notification is "high", "normal" or "low", and the `type` option is "info", "success", "warning" or "error".

```typescript
context.addUserMessage("User said this");
context.addAssistantMessage("Assistant responds");
context.addSystemMessage("System notification");

context.notify("Operation completed", {
  priority: "normal",
  type: "success"
});
```